**To be safe, I re-specify the key, URL and headers every time I call `WithOptions` on my Anthropic C# client. Necessary?**

No. In the C# SDK v13, `WithOptions` makes a copy of the client using a modifier you supply, and when that modifier passes no credential the copy keeps three things from the original: its credential, its `BaseUrl` and its `ExtraHeaders`. That holds even if the modifier returns new `ClientOptions` rather than adjusting the existing ones. So you can leave those values out and change only the setting you care about. Passing a credential in the modifier is a different case: it replaces the client's credential, whichever kind the client had.